**The conditional last step of SDK transformation**

Validation against the original schema closes the sequence that most Claude SDK helpers follow for structured outputs, and it is conditional: it runs only if the helper validates responses. It matters because the schema sent to Claude is simplified, with unsupported constraints such as `minimum: 100` removed and noted in the field's description. When the step runs, the response is tested in your code against the schema as you wrote it, with all of its constraints.